# Frequently asked questions about the words on Claude buttons

These answers cover the text and branding of the buttons for Claude Platform OAuth, which is in beta.

**How many Claude buttons can an application add?**
There are two. The sign-in button is for signing in with Claude, and the Linked billing button is for Linked billing. They have the same design, so the label is what tells a user which one is on the screen.

**What can the sign-in button say?**
Six phrases are available, and any one of them is acceptable:

1. Sign in with Claude
2. Sign up with Claude
3. Continue with Claude
4. Log in with Claude
5. Link your Claude account
6. Link your Claude identity

**Does the Linked billing button offer a similar choice?**
It does not. That button has a single phrase: "Link your Claude organization".

**Three phrases start with "Link your Claude". Which belongs where?**
The last word decides it. "Account" and "identity" are labels for the sign-in button. "Organization" is the label for the Linked billing button. A developer who writes "Link your Claude account" on a billing button has used sign-in wording by mistake.

**Where are the rules for showing the Claude name and logo?**
Each button has its own terms. For the sign-in button, the Linked Identity Terms at https://www.anthropic.com/legal/linked-identity-terms say how the name and logo may be used. For the Linked billing button, the Linked Billing Beta Terms at https://www.anthropic.com/legal/linked-billing-terms do the same. An application that shows both buttons has both sets of terms to read.